The engineering lead of a three-person startup has a checklist for a new project: start a database on each laptop, change its schema, generate starter code, add automated builds, and eventually move to the cloud. He wonders whether a single add-on could teach the team's agent all of those steps.

Microsoft's Azure SQL Developer plugin, listed in the Claude plugin marketplace, covers that range according to its listing. The plugin is a set of agent skills for the Azure SQL Database engine running locally in a container. The listing names seven tasks that it teaches an agent:

1. Run the engine.
2. Connect to it.
3. Migrate.
4. Scaffold.
5. Build RAG (retrieval-augmented generation).
6. Wire CI (continuous integration).
7. Go local-to-cloud.

His list maps onto running, migrating, scaffolding, wiring CI and going local-to-cloud, while connecting and building RAG are also included.